**Q: I just added a Claude Approvals policy, and the Claude Code Review row on our Usage page has no spend limit. Will one appear, or is that my job?**

That depends on which of two cases you're in. The **Claude Code Review** row under **Services** at **Organization settings > Usage** can start without a limit:

- **The row shows a dash where the limit goes.** A monthly limit is set for you when a policy's first billed review starts. Change it once the amount shows.
- **Code Review was turned on before your policy.** The row has no limit until you set one.

To set or change it, an Owner opens the row's menu and selects **Edit spend limit**. The limit covers the policy's reviews together with Code Review's other reviews.